Direct query mode in the privacy-legal plugin's policy-monitor skill (anthropics/claude-for-legal) starts when a user describes a proposed new practice, for example:

```
/privacy-legal:policy-monitor "We want to start using behavioral data to personalize onboarding emails"
```

The skill tells Claude to pull six things from that description: what data is collected or processed, the purpose, who else is involved (vendors, partners, third parties), who the data subjects are, whether there is automated decision-making, and whether any new disclosure to data subjects is required.